**Letting customers connect without registering an OAuth client first**

Suppose you run an OAuth-protected remote MCP server and want customers to add its URL in Claude and connect, skipping any step where they register an OAuth client with you beforehand. To make that possible for custom connectors, have your authorization server support either Client ID Metadata Documents (CIMD) or Dynamic Client Registration (DCR). The remaining way for Claude to identify itself is a client ID that the customer has already registered with you and enters in the dialog.